**Does connecting Claude to Synapse.org unlock every dataset?**

*A labmate told me that once the Synapse.org connector is linked to Claude, I can pull anything on Synapse, even the controlled projects. True?*

Your labmate is mistaken. The Synapse.org connector for Claude offers search along with data and metadata retrieval, but the access controls defined for each Synapse project still decide what you can reach. Some data on Synapse are publicly available. Other data require approval from Synapse's governance team before you can access them, and that requirement applies when you work through Claude as well. If the dataset that you need falls in the second group, obtain that approval first.